"What do we actually sound like?" asks the new communications officer at a regional museum. She has a folder of approved exhibition texts, newsletters and donor letters, but nobody has ever described their style, and her colleagues' opinions contradict one another.

The Brand Tone Skills - Automations.app plugin, listed in the Claude marketplace, includes a skill for this called brand-voice-audit. It audits approved brand writing samples and identifies recurring voice traits, language patterns and inconsistencies. It also separates observed evidence from guesses, so she can tell what the texts show from what is only supposed about them. One of the skill's uses is voice discovery, which is her task. She gathers the approved pieces from her folder and gives them to brand-voice-audit as the samples to examine.